**Which version and beta headers go on a request to list work items in an environment?**

The Claude API's beta List Work Items endpoint (`GET /v1/environments/{environment_id}/work`) takes two headers, both marked optional: `anthropic-version`, a string, and `anthropic-beta`, an array of `AnthropicBeta` values. Anthropic's example requests send them like this:

```
anthropic-version: 2026-10-21
anthropic-beta: managed-agents-2026-04-01
```

Those same two values appear in the examples for the direct Claude API, for Claude Platform on AWS, and for Claude Models on Google Cloud (Anthropic managed). What changes between the three is the URL and the authentication: the environment key as a bearer token on the Claude API (a Claude API key is rejected), and the platform's own credentials on AWS and Google Cloud.